Speed is the priority for generating summaries, while detecting hallucinations can take longer but demands more accuracy, according to software engineer Clara Park. Since the criteria vary this way, her team assigns each task to whichever model does best on it. Performance is measured on real examples of hallucinations, out-of-scope handling, and edge cases in intent classification, which together form the internal test set that Delight.ai maintains for its customer support AI agents.